Ending Anthropic's ability to list and delete objects in your Google Cloud bucket requires removing Anthropic's grants, with the Anthropic account team's confirmation obtained first. This holds for customer-owned storage in the Enterprise Frontier Safeguards (EFS) beta. One shortcut doesn't achieve it, because Anthropic's accounts keep both abilities afterward: disabling the bucket's encryption key.